**Share with groups on Claude Enterprise**

**Share with groups** is a setting on Claude Enterprise plans that an Owner turns on. With it on, a member who shares a plugin can add a user group as well as individual people. One condition affects the recipients: anything that reaches a person only through a user group stays turned off until that person turns it on. To start using the plugin, each such recipient opens it and enables it.